**Questions and answers about learning Claude as a small business**

*Is there Claude Academy training that respects what my company stands for?*
"AI Fluency for small businesses", part of the Claude Academy collection "Claude for small business", applies its method to everyday tasks like research, customer data, and operations while keeping that work aligned with your mission and values. The method is the 4D Framework: Delegation, Description, Discernment, and Diligence.

*What recurring jobs can the Claude for Small Business plugin help with?*
Its workflows include getting a Monday brief, closing the month, and planning payroll.

*Where can I see what Claude does during those jobs?*
"Using Claude for your small business" on Claude Academy walks through the payroll, month-close, and Monday-brief workflows and describes Claude's part at every step.

*My staff can spare only a short break for training. What fits?*
The same collection offers six tutorials, none longer than 7 minutes and none shorter than 4. The two 4-minute ones are "Get started in Claude Cowork in three steps" and "Getting started with connectors". At 5 minutes each are "Getting started with Claude" and "Choosing between Claude Cowork or Chat". The longest, at 7 minutes apiece, are "Choosing a Claude model for knowledge workers" and "Intro to Projects".

*Which tutorial helps someone who can't tell whether to use Claude Cowork or Chat?*
"Choosing between Claude Cowork or Chat" addresses that choice in 5 minutes.